Before recommending an AI tool to a client, an independent IT consultant always checks whether named companies already use it for real work. His client's leadership will ask who else has gone beyond a trial, and he wants specific names to give them.

For Claude Cowork, Anthropic's guide "Deploying Claude across your organization: How Anthropic uses Cowork" supplies three. According to the guide, customers running Claude Cowork in production include Thomson Reuters, Zapier, and Jamf. The word "including" in the guide marks these as some of the customers and does not present them as a complete list. The consultant can cite the three companies to his client as Anthropic's statement, and he can read the guide for its examples, which come from such customers alongside Anthropic's own finance, legal, sales, and product teams.